**I saw something called B12 in the Claude marketplace. What do I actually get if I add it?**

B12 is a plugin listed in the Claude marketplace on claude.com, and it includes two skills. The first is Website Generator, identified as `website-generator`, which creates a B12 website from a brief description. The second is B12 Website Editor, identified as `b12-website-editor`, which edits a live B12 website using Claude's browser access in Claude Cowork. The two skills cover different jobs: one produces a new site from what you tell it, and the other changes a B12 site that is already live. The listing page has an "Add to Claude" link for the plugin.